Claude in Chrome, Anthropic's browser extension for Chrome, can clean up a cluttered Gmail inbox. It scans the messages, identifies promotional and marketing emails, newsletters and automated notifications, and presents what it found as a list for the user to review. The user then decides what to delete in bulk rather than opening and removing messages one at a time. The prompt tells Claude what to look for and what to leave alone, and instructs it to wait for approval before deleting the flagged emails.